**Q: Which old Zoom SDK methods have been deprecated, and what do I call in their place?**

The SDK Upgrade Guide in the partner-built Zoom plugin, part of Anthropic's knowledge-work-plugins repository, lists three replacements:

| Old method | Replacement | Version |
|---|---|---|
| `ZoomMtg.init()` | `client.init()` | Web SDK 3.x |
| `startVideo()` | `startVideo()` + `renderVideo()` | Video SDK 1.8+ |
| `getMeetingUUID()` | Use webhook payload | Meeting SDK 2.x |

Only the first is a swap of one method for another. In Video SDK 1.8+, `startVideo()` stays, but it is followed by a second call, `renderVideo()`, because video rendering became a two-step process. For `getMeetingUUID()` the guide names no new method and says to use the webhook payload instead.